Restaurant owners pay a small software firm to keep their menus current on several delivery websites, and the firm wants Claude to navigate those sites and make the changes. The founder needs the fixed token cost of each request before setting a price.

The browser use tool fits, and it follows standard tool use pricing. Declaring `browser_toolset_20260801` with its default members adds about 6,600 input tokens to a request: about 6,670 on Claude Sonnet 5 and about 6,610 on the other supported models. Those tokens include the member tool definitions and the tool use system prompt. The count moves with the configuration. Turning on all four optional members adds about 880 tokens, while disabling members with `configs` lowers it. Screenshots and page text returned as tool results come on top of this overhead.